**My cURL call to Claude Opus 5.6 on Amazon Bedrock signs fine. What should I watch for when I switch the URL to Claude Haiku 4.5?**

Watch the colon. Claude Haiku 4.5's base Bedrock ID is `anthropic.claude-haiku-4-5-20251001-v1:0`, and the model ID sits in the URL path. For any model ID containing a colon, use cURL 8.9.0 or later, which signs that path correctly. The Claude Opus 5.6 ID, `anthropic.claude-opus-5-6`, has no colon.

The signing options for the `bedrock-runtime` endpoint stay as they are. For `us-west-2` they read:

```bash
  --aws-sigv4 "aws:amz:us-west-2:bedrock" \
  -u "$AWS_ACCESS_KEY_ID:$AWS_SECRET_ACCESS_KEY" \
  -H "x-amz-security-token: $AWS_SESSION_TOKEN" \
```

The first names the region and service, the second supplies the key pair from environment variables, and the header carries the session token.